Hostinger Horizons, the website and app builder that Hostinger launched with Claude, produced several results according to Anthropic's case study. It turned web creation from a days-long technical challenge into a conversational process that takes just minutes. It shrank early-stage user churn, the loss of new users soon after they start. It also expanded Hostinger's addressable market to include creators who previously couldn't navigate traditional website builders.